Every user in a Claude Enterprise organization can see features switch off or behave differently after one admin action, and that action has no undo. An Owner who wants to see the effects before the whole company does should run the experiment in a separate organization. The action in question is adding a customer-managed encryption key (CMEK) under **Encryption keys** in claude.ai, which applies across the organization and not to a single workspace.